**Indirect prompt injection resistance in Claude Sonnet 5.5**

Indirect prompt injection means malicious instructions that reach a model through tool results and other content it reads during a task. Claude Sonnet 5.5 is trained to resist it, and sometimes that leads it to suspect a genuine user message. The risk arises when text the user typed mid-task is delivered inside a `tool_result` block, or as a mid-conversation system message directly after a tool result. The model can then report that the tool result held text posing as the user, and either ignore the message or ask the user to confirm it.